**Surely Anthropic sends the risk detection alert emails for us, with nothing to configure? We run Claude Managed Agents self-hosted.**

There is something to configure. To get email alerts from risk detection, the feature that reviews the agents you choose, set up email on your self-hosted server first. Put that step ahead of turning risk detection on in the console. Results are also in the console: after a check ends, the **Risk detection** page shows one row for each risk and agent, high risk first. Selecting a risk and then a session opens the finding, the evidence, and a recommended fix.